A school librarian asks Claude for slides for a parents' evening and wants them to look tidy rather than crammed. The pptx skill in Anthropic's anthropics/skills GitHub repository gives concrete measurements for this. A skill is a folder of instructions that Claude loads for a specialized task, and this one covers PowerPoint files.

The spacing rules are:

- Margins of at least 0.5" from the slide edges.
- Gaps of 0.3-0.5" between content blocks.
- Breathing room left on the slide instead of filling every inch.

The skill also warns against mixing spacing randomly. Claude is told to choose either 0.3" or 0.5" gaps and use that choice consistently. For the librarian's deck, the reading-list cards on one slide and the event schedule on another would share the same gap, and nothing would sit closer than 0.5" to an edge.